Owen manages cloud infrastructure from a Mac on an office network where a proxy intercepts encrypted traffic. When Claude Code runs `terraform` or `gcloud` for him in isolation, the tools can't verify the connection, and `gh` behaves the same way.

The Claude Code setting for this case is `sandbox.enableWeakerNetworkIsolation`. It belongs to the sandbox, which isolates Bash commands from the filesystem and network. On macOS, the setting lets `gh`, `gcloud` and `terraform` verify TLS behind a MITM (man-in-the-middle) proxy while running inside the sandbox, so Owen doesn't have to move these tools out of it. As the key's name says, the network isolation that results is weaker.

The key can go in any settings file. Owen's choices are `~/.claude/settings.json`, the project's `.claude/settings.json`, `.claude/settings.local.json`, or the managed settings his organization deploys.